**What max request body size should I configure for an Inference hooks endpoint?**

64 MiB is the ceiling. No frame Anthropic sends to your AI security server exceeds it, whatever the frame's kind. Requests arrive uncompressed.

The limit matters before an Owner switches on **Send file content**, which puts the uploaded file inside the file frame. You have two ways to be ready:

1. Make your server accept request bodies up to 64 MiB.
2. Have an Owner reduce **Largest file size (MB)** until file frames fit under what your server accepts.

Settle one of these before content is turned on. File frames come from file checks, which are in beta, and Inference hooks are available only to Claude Enterprise organizations.